**Q: New to the Claude API and building a coding agent. Is there a setting where the model figures out on its own how much reasoning a step needs?**

That's adaptive thinking, where Claude determines both when to think and how much. Claude 4.6 and later models support it, as does Claude Mythos Preview. The request setting looks like this:

```text
thinking: {type: "adaptive"}
```

Thinking helps most with complex multistep reasoning and with reflecting after tool use, which describes a coding agent well. Adaptive thinking is the recommended choice for agentic work generally, including multistep tool use, complex coding, and long-horizon agent loops.